**Pre-launch checklist for spend caps on Claude Managed Agents**

Work through these items before an agent runs unattended.

**1. Confirm the platform.** Session budgets, which cap a session's spend at public list rates, are part of the Managed Agents beta (`managed-agents-2026-04-01`). It runs on the Claude API, Claude Platform on AWS and Claude Models on Google Cloud (Anthropic managed).

**2. Know what is retained.** Sessions are stateful, and transcripts persist until you delete them. The feature is not ZDR-eligible, except for self-hosted Managed Agents under Legacy ZDR.

**3. Put a budget in every create call that needs one.** Creation is the only moment to attach it, and a later attempt on an unbudgeted session gets a 400 error. In Python:

```python
session = client.beta.sessions.create(
    agent=agent.id,
    environment_id=environment.id,
    budget={
        "type": "limit",
        "max_list_cost": {"amount": "500", "currency": "USD"},
    },
)
```

This caps the session at $5, because `amount` is in cents. No `type` other than `"limit"` exists, and `USD` is the one supported currency.

**4. Cover deployments.** A deployment accepts the same budget and applies it to each session that it starts.

**5. Leave headroom.** Model spend can pass the cap by up to one model request per thread. Tool calls in those final responses still execute, and their web searches and running time count as well. Set the cap below your true limit by that margin.

**6. Decide who resumes paused work.** A budgeted session's cap can be changed or removed at any time, and an accepted update resumes the work that the budget paused.